**The `license` and `commands` from my root `SKILL.md` showed up in the plugin's manifest after upload, but my `hooks` didn't. Bug?**

That is the intended behavior of the Plugins API for Claude Enterprise. When a top-level `SKILL.md` has frontmatter that declares plugin components under a manifest key, such as `commands` or `mcpServers`, the server merges those keys into the manifest. It also brings over the frontmatter's `description`, `version`, and `license`.

`hooks` are the exception: they stay with the skill and are not merged. One more rule decides conflicts. If `.claude-plugin/plugin.json` and the `SKILL.md` frontmatter both set a value, the one in `plugin.json` wins.